A game developer named Yuto had an unattended Claude Code job that relocated itself into a separate git checkout to rework a physics module. He knew he would need to restart the job's process later and worried that hours of discussion would be gone, so he considered writing a summary to paste back in.

His job was a background session, a full Claude Code conversation that keeps running without a terminal attached, and the separate checkout was a git worktree. Such sessions are managed from agent view, opened with `claude agents` and currently in research preview. Claude Code v2.1.207 covered his exact case: a background session that had moved into a worktree began keeping its conversation when its process was restarted from agent view. With that version installed, Yuto could restart the session there and continue the same conversation without a handwritten recap.